Before a workshop, an instructor starts the Browser Automation Demo from Anthropic's claude-quickstarts repository so the class can watch Claude operate a website:

```bash
docker-compose up --build
```

The container starts, but he cannot see the browser.

In this demo, Playwright and Chromium run inside a Docker container on an XVFB virtual display, and a VNC/NoVNC server provides visual access to that display. The troubleshooting notes in the `browser-use-demo` README give three things to try when the browser is not visible:

1. Check that port 6080 is accessible.
2. Refresh the NoVNC page.
3. Make sure Docker has sufficient resources allocated.

If port 6080 is reachable and a refresh changes nothing, Docker's resource allocation is the remaining item on that list.